The backend of a crossword-hint app was written around Anthropic's Messages API and reads replies as SSE streams. Its owner is moving the app onto Amazon Bedrock and dreads rewriting everything for AWS-style calls and AWS's own stream format.

Bedrock offers a closer match. The integration named Claude in Amazon Bedrock serves Claude models on the `bedrock-mantle` endpoint. It uses the Messages API at this path:

```
/anthropic/v1/messages
```

Streaming there is done with SSE, the format the app already consumes. The condition is model availability: this route covers only the models offered on `bedrock-mantle`, so the owner should confirm that the app's model is among them.

The alternative on Bedrock is the `bedrock-runtime` endpoint. It works through the `InvokeModel` and `Converse` APIs and uses AWS event-stream encoding, which is the format the owner hoped to avoid.